**Q: Does Claude Academy's Amazon Bedrock course teach how to measure whether a prompt works, or only how to write one?**

It teaches both, in two separate modules, and measurement comes first. In the "Claude with Amazon Bedrock" course, the "Prompt evaluations" module covers a typical eval (evaluation) workflow, generating test datasets, running the eval, model-based grading and code-based grading.

The "Prompt engineering" module follows and deals with the writing itself. Its lessons are about being clear and direct, being specific, giving a prompt structure with XML tags, and providing examples. Each of the two modules opens with an introductory lesson and finishes with its own quiz.